# Decision Guide: Immersive Mode or Camera Mode for a Zoom App

The Zoom Apps Layers API offers two rendering modes. The questions below draw on the comparison in the camera mode example of the `zoom-apps-sdk` skill, part of the partner-built Zoom plugin for Claude in `anthropics/knowledge-work-plugins`.

**How much of the meeting should the app change?** If it needs to take over the entire meeting view, choose immersive mode. If it should alter nothing beyond the camera feed of the person using it, choose camera mode.

**What kind of feature is it?** The example lists custom layouts as the use case for immersive mode. Personal overlays and branding, such as a name tag or a bar carrying a company name, are the use case it gives for camera mode.

**Does the design rely on a webview layer?** This question does not settle the choice, because `drawWebView` works in both modes. In camera mode the method renders the app's home URL off-screen and places it on the camera frame as an overlay.

**Is the team ready to handle a startup delay?** Immersive mode uses a standard WebView. Camera mode uses CEF (Chromium Embedded Framework), which takes time to initialize, and draw calls made too early fail silently. A camera mode app therefore has to wait or retry. The example waits for the `onRenderedAppOpened` event in its quick start and also offers this retry helper with exponential backoff:

```javascript
async function drawWithRetry(drawFn, maxRetries = 5) {
  for (let i = 0; i < maxRetries; i++) {
    try {
      await drawFn();
      return; // Success
    } catch (error) {
      if (i === maxRetries - 1) throw error;
      await new Promise(r => setTimeout(r, 200 * Math.pow(2, i)));
    }
  }
}
```